To budget a test of her Claude-powered claims-triage agent, an insurance developer pulls three months of production logs and averages the tokens per request. The number looks authoritative, so it goes into the budget request.

Historical-log surveys and dataset medians are routinely 2-4× off as a basis for an eval's cost. They don't reflect the mode flags, cache state, agentic turn count or retries that the eval actually runs. The triage agent may take more turns on the test claims than on typical traffic, for example.

The estimate should be derived from one thing only: the actual `usage` data recorded by the pilot, a small trial run of the eval on a handful of inputs. She runs the pilot, confirms that each result row has `usage` filled in, and computes tokens and dollars from those rows.